**Telling Claude Tag API objects apart in JSON**

Two kinds of record in the Enterprise-only, beta Claude Tag API share one set of fields: IDs, settings with their sources, and setup and last-change times. The `type` value and the `slack` field, which carries Slack's own identifiers, distinguish them. Seeing `slack_workspace` with nothing but `workspace_id` under `slack` means you have a workspace object. Seeing `slack_channel` with both `workspace_id` and `channel_id` means you have a channel object.